`has_more` is a boolean field at the top level of the Claude API's List RBAC Group Members response. It indicates whether there are more results in the requested page direction. In the example 200 response the field reads:

```json
"has_more": false
```

A value of `false` means no further results lie in that direction. The endpoint is a beta part of the RBAC Groups API, which is available to Claude Enterprise organizations only.